**Q: New to Claude Code here. I've added a few agents, skills and hooks, and I suspect some of them are silently doing nothing. Where do I look?**

Start with the `/status` command. Claude Code 2.1.327 added a list there that reports these configuration problems:

- broken agent, skill, command and output style files
- keybinding errors
- an unavailable sandbox
- permission settings that are ignored
- hook matchers that never match

A skill file that is broken, or a hook whose matcher never matches anything, now appears in that list. The same release also added a note in `/config` that shows when other settings override a row, so check there if a value you picked seems to have no effect.